**Q: I keep seeing the name Magnific next to Freepik. Are they the same company, and what does it actually do?**

Yes, Magnific is the AI creative platform that relaunched from Freepik in April 2026. It is based in Málaga, Spain. The company began with standalone generative tools and grew into a platform that integrates image, video, audio and 3D generative models from many providers. It wraps those models in professional collaborative workflows, puts custom agents on top, and offers a library of more than 250 million assets. According to Anthropic's case study on the company, Magnific serves over a million paying subscribers. Its Magnific Agent, which takes enterprise teams from a brief to finished assets, is built on Claude.